**Worked Example: Planning a Project with Areta and Claude**

Suppose that a person has spent several days talking about a garden redesign, and that their wearable captured those conversations. They have connected Areta, a Claude marketplace plugin that turns such conversations into memories. The plugin supplies five tools: `fetch_transcript`, `get_live_context`, `list_memory`, `search_memory` and `read_memory_notes`. The imagined requests below follow the uses that Areta's listing describes.

**Step 1: Recall.** The person asks Claude what was said about the garden's budget. Recalling what was said is one of the things the listing says a connected Areta allows.

**Step 2: Search and check.** Next they search for mentions of the planting schedule. Areta lets users search their own memories and those explicitly shared with them. Supporting transcript excerpts are there so that the details can be checked.

**Step 3: Connect.** The budget came up in one conversation and the layout in another, so the person asks how the two relate. Connecting ideas across conversations is a second capability in the listing.

**Step 4: Draft.** Finally, they ask for a written plan with next steps. The listing says that past discussions can be turned into useful drafts and next steps, and it suggests developing a project from goals and constraints already discussed.

Project development is one of three suggestions in Areta's listing. With the other two, the same person could reflect on their week, or recover commitments, such as a promise to call the landscaper.